**Someone on my team asked for a higher spend limit and it's sitting there waiting. I'd like to say yes from a script instead of clicking around. Does the Claude API let me do that?**

It does. The Approve Spend Limit Increase Request endpoint, one of the Claude API's beta organization endpoints, approves a pending spend limit increase request. Send a `POST` to the request's path with `/approve` at the end:

```
POST /v1/organizations/spend_limit_increase_requests/{spend_limit_increase_request_id}/approve
```

The endpoint applies to requests that are pending. A request approved through this call has the resolution `decision`, which differs from `auto_approval`, the resolution for requests approved automatically under the organization's auto-approval setting.